**Q: Our refused requests go into a queue that drains every half hour. Will the fallback credit tokens still be good by then?**

Half an hour is too late. Fallback credit (Messages API, beta `fallback-credit-2026-07-01`, sent on both requests) lowers the cost of retrying on another Claude model, and the retry has to go out within 5 minutes of the refusal.

Redeeming it takes three more things:

- Send the same request again.
- Address it to a permitted fallback model.
- Copy the value of `stop_details.fallback_credit_token` from the refusal into the retry's `fallback_credit_token` parameter.

Retry promptly instead of waiting on the queue. Note also that some refusals carry no token, and a token that fails returns a 400 error by default.